A developer at a ski resort clicks the button to try out his prompt-checking server and gets the result "Signing secret required". He starts combing through the server's code for a mistake.

The fix is in claude.ai, not on his server. He is configuring Inference hooks, the Claude Enterprise feature that sends prompts and tool calls to an AI security server and waits for an allow or deny verdict. The server verifies the signature on every request with the organization's webhook signing secret, and the connection test is no exception. This **Test connection** result means that the organization has no signing secret, so the test would go out unsigned. To resolve it, he clicks **Generate secret** under **Request signing**, gives the secret to his server for signature verification, and runs **Test connection** again.